**Which screenshot did Claude ask for?**

A wedding caterer's assistant collects guest counts from an online RSVP page and enters them in a desktop kitchen planner. The developer wants page-level control for the web half without giving up the mouse and keyboard for the planner.

The Claude API allows both in one request: the browser use tool, the closer fit for work that stays inside webpages, can be declared next to the computer use toolset (`computer_toolset_20260801`). The two operate independently, and each has its own coordinate frame, so a point from one shouldn't be applied to the other.

Some member tools, such as `screenshot` and `key`, have the same name in both toolsets. The `toolset_name` field on each `tool_use` block tells them apart. When Claude Opus 5.5 sends a block with `"name": "screenshot"` and `"toolset_name": "computer"`, it wants the desktop display.